When a Security posture results request to the Compliance API comes back as not found, the organization must not be recorded as free of failed controls, and an immediate retry is the wrong move. The error body gives no help in diagnosing the reason, since it is identical for all causes and matches what a nonexistent path returns. This outcome is the 404 status with `error.type` of `not_found_error` on `GET /v1/compliance/organizations/{organization_id}/security_posture`.